**Q: What does the Claude for Office add-in send when it calls my bootstrap endpoint?**

It sends a GET request. The bootstrap endpoint is the HTTPS handler that an admin hosts to return per-user config, and the claude-for-msft-365-install plugin's bootstrap command specifies the request like this:

```
GET <bootstrap_url>                            # exactly as configured
Authorization: Bearer <entra_token>            # only if entra_sso=1 in manifest
X-Claude-User-Agent: claude-<app>/<version>    # always sent
```

The add-in uses `bootstrap_url` exactly as you configured it. Your handler can count on `X-Claude-User-Agent` arriving on every call. The `Authorization` header, which carries the user's Entra token, is conditional: it appears only when the add-in manifest sets `entra_sso=1`.